**Enabled the MCP events flag in my project's local settings. Nothing happens in Claude Code. What did I miss?**

Two things can cause that. First, Claude Code disregards `CLAUDE_CODE_EXPERIMENTAL_MCP_EVENTS` when it appears in project or local settings, which is where yours is. Move it out, for instance into the shell that starts Claude Code:

```bash
export CLAUDE_CODE_EXPERIMENTAL_MCP_EVENTS=1
claude
```

Second, check your version, because the variable requires Claude Code v2.1.345 or later. On a new enough version, with the value `1` set somewhere it counts, MCP events are turned on. Add the `export` line to `~/.bashrc`, `~/.zshrc`, or your shell's profile file to keep it across terminal sessions.